**`_meta.ui.visibility` and grant enforcement in the MCP Inspector's Apps tab**

`_meta.ui.visibility` on a tool is checked by the MCP Inspector's Apps host when the view of an MCP App (a tool that carries UI) sends `tools/call`. If the target tool's visibility excludes `"app"`, the call is refused with error `-32602` before it reaches the server. A call for a tool that the server does not list is refused the same way. The host also removes any frame that tries to navigate away from the document it loaded, and it shows the reason.